**Forced `tool_choice` and prompt engineering**

`tool_choice={"type": "tool", "name": "print_sentiment_scores"}` makes Claude call the named tool in a Claude API request, but basic prompt engineering is still recommended with it. A prompt should state the task and mark off the input with XML tags. In Python, where `query` is the tweet:

```python
prompt = f"""
Analyze the sentiment in the following tweet:
<tweet>{query}</tweet>
"""
```

The string is then sent as the user message. Forced tool choice is accepted on Claude Haiku 5.5, and Claude Opus 5.5, Claude Sonnet 5.5 and Claude Fable 5.1 reject it with a 400.